High school students who write a first mechanistic explanation on their own, before any investigation, are doing productive work even when the room is quiet. That is how a grades 9–12 science lesson spends its first 5–10 minutes, once students have met an observable phenomenon that is complex and carries social or scientific relevance. The unit driving question goes up, and the day's work is tied to the explanatory model the unit is developing: which piece of the big puzzle does this lesson investigate? Anthropic's `k12-lesson-plan-creation` skill calls this phase Launch Phenomenon.